**`helm uninstall` and the stop sequence around it**

`helm uninstall mcp-tunnel -n mcp-tunnel` is the third of four commands that stop a compromised Claude Enterprise MCP tunnel stack on Helm. Run them only once the Owner has archived the tunnel. They cut open calls.

```bash
kubectl delete deployment,replicaset -n mcp-tunnel -l app.kubernetes.io/instance=mcp-tunnel --cascade=orphan
kubectl delete pod -n mcp-tunnel --grace-period=1 \
  -l app.kubernetes.io/instance=mcp-tunnel,app.kubernetes.io/component=gateway
helm uninstall mcp-tunnel -n mcp-tunnel
kubectl -n mcp-tunnel get pods
```

Installs managed by Argo CD or `kubectl apply` omit the `helm uninstall` line, and Argo CD installs turn off automated sync before starting. Replace `mcp-tunnel` if the install has another name.